**Authentication in the List Agent Versions (Amazon Bedrock) curl example**

List Agent Versions, a beta Managed Agents endpoint of the Claude API on Amazon Bedrock, is authenticated in its curl example with AWS SigV4 request signing and AWS credentials. The `--aws-sigv4` flag names the Region and the `bedrock` service, `--user` carries the access key ID and secret access key, and the `x-amz-security-token` header carries the session token:

```bash
--aws-sigv4 "aws:amz:$AWS_REGION:bedrock" \
--user "$AWS_ACCESS_KEY_ID:$AWS_SECRET_ACCESS_KEY" \
-H "x-amz-security-token: $AWS_SESSION_TOKEN"
```